The sales team at Henrik's software company says that a tool connection vanished from their desktop app, while engineering still has it. Henrik, the workspace administrator, wonders whether someone changed what the sales group gets or reshuffled which group takes priority.

Both kinds of edit appear in the Compliance API. He calls GET `/v1/compliance/activities`, filters `activity_types[]` to `claude_desktop_deployment_configuration_updated` (recorded when the Claude Desktop deployment configuration is created or replaced), and reads the optional `local_execution_settings_changed` array. Two paths matter:

```
group_settings["<group id>"].mcp.managedServers
group_settings.entries
```

The first appears when the update added, changed or removed the setting for which managed MCP servers a group's members are given. The second stands for the groups' priority order. The array holds paths only, so it does not show which servers were in the list or what the new order is.